To connect Zoom Video SDK callbacks to video windows on Windows, the object that receives the callbacks can also hold the object that manages subscriptions. The rendering example in the partner-built Zoom plugin for Claude does this. A `VideoCanvasManager` is allocated from two inputs, the parent window handle (`HWND`) and the SDK pointer (`IZoomVideoSDK*`), and it is freed when its owner is destroyed. That owner is `MyDelegate`, a subclass of `IZoomVideoSDKDelegate` that stores the pointer in `m_videoManager`.

```cpp
MyDelegate(HWND parentWindow, IZoomVideoSDK* sdk) {
    m_videoManager = new VideoCanvasManager(parentWindow, sdk);
}

~MyDelegate() {
    delete m_videoManager;
}
```